**Adaptive thinking: the thinking block is not guaranteed**

Adaptive thinking, set on a Claude API request with `thinking={"type": "adaptive", "display": "summarized"}`, can produce a response with no thinking block. In an illustrative run on `claude-opus-5-6`, the first response to a follow-up question goes directly to a `tool_use` block, the block that requests a tool call. Python code that dispatches on each block's type needs no extra branch:

```python
for block in response.content:
    match block.type:
        case "thinking" if block.thinking:
            print(f"[thinking] {block.thinking}")
        case "tool_use":
            print(f"[tool_use] {block.input['id']}")
        case "text":
            print(f"[text] {block.text}")
messages.append({"role": "assistant", "content": response.content})
```